# Troubleshooting: "The import can’t start until a one-time download finishes"

**Product:** Claude Desktop on third-party (3P), which runs on your organization's own inference provider
**Feature:** the import wizard for claude.ai conversations and projects

## Symptom

The wizard reports **The import can’t start until a one-time download finishes**. If you sign in to claude.ai to fetch your export, the message can come right after you click **Fetch export**, under the heading **Couldn’t fetch your export**.

## Cause

Two things are true at once. This computer has no version of the Claude CLI binary that can import a claude.ai export, and the download of the binary isn't finished.

The Claude CLI binary is the helper program that runs your conversations, and every claude.ai import goes through it too. Claude Desktop downloads the version it needs separately from the app, when you start a new conversation or task. The exception is an organization that deploys the offline installer.

## Fix

1. Wait a few minutes. A download that is running continues after the message appears.
2. Run the import again. If the download failed, running the import again retries it.

## If the message returns

Ask your administrator for two things:

- to follow the "Workspace or Claude CLI fails to download" troubleshooting steps
- to leave any earlier version of the Claude CLI binary in place